**Checking the scopes and expiry of a stored MCP access token**

To learn what a stored token contains without exposing it on screen, the MCP Inspector's experimental `mcpdo` client prints a summary. An opaque token is described by the `scope` and `expires_in` from its token response. A JWT is decoded to show issuer, audience, subject, client and scopes, plus issued-at and expiry times relative to now, but no signature verification takes place. The summary comes from `auth/show`, which accepts a URL or a name:

```bash
mcpdo auth/show my-server
```